Users of Henrik's parts-ordering widget in Claude keep clicking buttons on an old copy higher up in the conversation and reporting that nothing happens. His code correctly blocks outdated copies from acting, but they look identical to the current one.

For an MCP App that runs the supersession election, where older instances set a `superseded` flag, the render function should make that state visible. It disables the buttons and shows a banner directing the user to the newest instance. A TypeScript example:

```ts
function render() {
  card.classList.toggle("superseded", superseded);
  badge.textContent = superseded ? "Superseded" : "Live";
  addButton.disabled = superseded;
}
```

`card`, `badge` and `addButton` are elements in the widget's own DOM. The `superseded` CSS class lets Henrik grey out the card, the badge reads "Superseded" or "Live", and the add button stops accepting clicks on outdated copies.